Field technicians use a phone app to ask questions about elevator maintenance manuals. Each manual runs to roughly 60k tokens and is sent whole to the Claude API. Most answers are right, but now and then a torque value in the reply differs from the printed one.

For tasks on long documents, meaning more than 20k tokens, Anthropic recommends asking Claude to extract word-for-word quotes first and perform the task afterward. Pulling the exact passages grounds the response in the actual text and so reduces hallucinations, which are statements that are incorrect or inconsistent with the given context. The app's prompt could read:

```text
<manual>
{{MANUAL}}
</manual>

First, extract word-for-word quotes from the manual that are relevant to the technician's question. Then answer the question using those quotes.
```

The technique lowers the error rate without removing errors entirely, so critical values still need validation.